**Our config file for Claude Opus 4.5 has a sampling block that nobody ever tuned. Can it stay when we point the service at Claude Opus 5.6?**

Delete it. A Messages API request to Claude Opus 5.6 that includes `temperature`, `top_p` or `top_k` can return a 400 error, and that holds even when the value is the default. An untuned setting is still a sent parameter, so omit all three from the request instead of resetting them.

The change affects code coming from Claude Opus 4.6, Claude Opus 4.5 and Claude Opus 4.1. If any of those settings were meant to shape the output, move that intent into the prompt and describe the behavior that you want from Claude Opus 5.6 in words.